Closing the terminal does not make the briefing agent in the Agent SDK workshop's guided demo (Claude Agent SDK, Python) lose preferences it saved with memory enabled, because those notes survive a restart. To make the agent forget them, run this command:

```bash
./workshop reset
```

Removing the underlying store by hand also clears them. That store, which you can open to inspect the raw saved memories, is the file `memory_store.json`.